Retrying five times with a pause is how a PHP developer at a dog-grooming appointment service handles every failed call. His storage setup script worked earlier, but now each retry comes back with a 401, and the loop keeps resending the same credential.

The script uses the Admin API for customer-owned storage in the Enterprise Frontier Safeguards (EFS) beta, which holds a workspace's Sealed Safety Data in an Amazon S3 bucket in your own cloud account. Those requests authenticate with an access token scoped `org:admin`, and that token is short-lived. The response to a 401 error is to get a new token, from an account with the admin role, and set `ANTHROPIC_AUTH_TOKEN` to it before sending the request again. The same rule holds whether the call goes out through cURL, the `ant` CLI, or an SDK such as the PHP one.